Twenty-four tools for working with projects, views, tiles, planners, tasks, workflows, collections, page layouts and users appear in the Claude marketplace entry for one plugin, xTiles. They share the `xtiles_` prefix, which is followed by a verb. Ten of the names use `get`, seven use `create`, three use `list` and two use `search`, while `update` and `delete` each appear once, in `xtiles_update_task` and `xtiles_delete_tasks`.